**I keep mixing up which ID goes first in the Python `memory_versions` calls. Are they all the same?**

They aren't. For a Claude Managed Agents memory store (beta), the Python SDK's `list` call leads with the store ID and accepts `memory_id` as a keyword filter. `retrieve` and `redact` act on a single version, so they lead with the version ID and receive the store through the `memory_store_id` keyword.

```python
versions = client.beta.memory_stores.memory_versions.list(store.id, memory_id=mem.id)
version_id = versions.data[1].id

version = client.beta.memory_stores.memory_versions.retrieve(version_id, memory_store_id=store.id)
client.beta.memory_stores.memory_versions.redact(version_id, memory_store_id=store.id)
```

Here `store` is the memory store and `mem` is one memory inside it. A memory version is the immutable snapshot written on each change. Remember that `redact` can't be applied to the version that is the current head of a live memory.